An admission policy is an extra step when Claude Code's self-hosted Agent Proxy (public beta) runs in a Kubernetes pod and the runners that host sessions are in the same cluster. Configure the policy to refuse pods in the runners' namespace that target the proxy's nodes. This comes on top of the two conditions for using a pod at all: nothing else reads the proxy's secrets, and nothing else changes the proxy.